**Q: How would I lay out Terraform so it makes a new workspace on Claude Platform on AWS and then manages things inside it?**

Split the work across two configurations. The first runs against a workspace you already have and applies `anthropic_workspace`. The new workspace is created in the region given by that block's `aws_region`:

```hcl
provider "anthropic" {
  platform       = "aws"
  aws_region     = "us-west-2"
  aws_account_id = "123456789012"
  workspace_id   = "wrkspc_01AbCdEf23GhIj"
}

resource "anthropic_workspace" "research" {
  name = "research"
}
```

After that apply finishes, take the new workspace's ID and set it as `workspace_id` in the second configuration's Anthropic provider block:

```hcl
provider "anthropic" {
  platform       = "aws"
  aws_region     = "us-west-2"
  aws_account_id = "123456789012"
  workspace_id   = var.research_workspace_id
}
```

Use the same `aws_region` in the second block, because that argument has to match the workspace's region.